Whenever Bashir wants to know what his edits would do to the Claude agent behind a laundromat machine-availability app, he starts a sync, asks for details, reads them and then carefully answers no. He worries that one day he'll hit the wrong key.

`ant apply`, the CLI command that keeps Claude API resources in sync with files (version 1.30.0 or later), has a flag for this. With `--dry-run` it prints the detailed plan and exits without changing anything:

```bash
ant apply . --dry-run
```

The output is the detailed plan that he has been reaching by answering `d` at the `Apply these changes? (y)es / (n)o / (d)etails` prompt. For each resource that would be created, it lists the fields. For each resource that would be updated, it gives a field-by-field diff.